The top-level `system` field is where Claude's OpenAI SDK compatibility layer puts every `system` and `developer` message, a behavior called hoisting. OpenAI's API permits those roles throughout a conversation, but the layer joins them with a single newline (`\n`) and places the result ahead of all messages. With `client` as an OpenAI Python client pointed at the Claude API:

```python
response = client.chat.completions.create(
    model="claude-opus-5-6",
    messages=[
        {"role": "system", "content": "You are a tutor."},
        {"role": "user", "content": "Explain fractions."},
        {"role": "developer", "content": "Use short sentences."},
    ],
)
```

Here `system` becomes `You are a tutor.\nUse short sentences.`